An expiry date is approaching for the certificate behind an auction house's lot-cataloguing agent, which reaches an internal MCP server. Bidding runs all week, and the developer's draft plan of scrapping the connection and making another would interrupt it.

An MCP tunnel on Claude Platform (research preview) can swap certificates without downtime. Anthropic verifies inner TLS to your proxy against the CA certificates registered on the tunnel, and up to two can be active at once. With the admin role in the Claude Console:

1. On the tunnel's detail page, click **Add certificate** and register the new one beside the old.
2. Redeploy the proxy with the new key pair.
3. Confirm that traffic flows.
4. Click **Revoke** on the old certificate's row.

Archiving has no place in this plan, because it permanently stops the tunnel from accepting connections.